**The apt pin written by the Claude Desktop offline package**

The offline Linux package of Claude Desktop on third-party (3P) writes an apt pin that blocks standard versions of the app. That pin isn't absolute: if you set a pin of your own on `claude-desktop`, yours can override it. The offline package's version ends in `+offline`, and anyone who repackages the file should keep `+offline` in the version.